**Test plan for a TypeScript URL allowlist in the browser toolset**

**Unit under test.** The TypeScript SDK's browser toolset (beta) calls a URL policy before a `navigate` call from Claude's browser use tool reaches your driver. The policy below is an example, not a production policy. `ToolError` and `BetaURLContext` are imported from `@anthropic-ai/sdk/helpers/beta/toolsets`.

```typescript
const ALLOWED_HOSTS = ["example.com", "iana.org"];
const SCHEME_PREFIX = /^[a-z][a-z0-9+.-]*:/i;

function isAllowed(url: string): boolean {
  if (url.toLowerCase() === "about:blank") {
    return true;
  }
  const withScheme = SCHEME_PREFIX.test(url) ? url : `https://${url}`;
  const parsed = URL.parse(withScheme.replaceAll("\\", "/"));
  const host = parsed?.hostname ?? "";
  const listed = ALLOWED_HOSTS.some((name) => host === name || host.endsWith(`.${name}`));
  return (parsed?.protocol === "http:" || parsed?.protocol === "https:") && listed;
}

function urlPolicy(ctx: BetaURLContext, url: string): void {
  if (!isAllowed(url)) {
    throw new ToolError(`blocked: ${url} is not on an allowed host`);
  }
}
```

**Cases.**

| Input | Expected | Rule exercised |
|---|---|---|
| `About:Blank` | allowed | matched first, in any letter case |
| `http://example.com` | allowed | exact host |
| `docs.example.com` | allowed | `https://` added, then a dotted suffix |
| `https://myiana.org` | refused | no dot before `iana.org` |
| `ftp://iana.org` | refused | scheme is neither `http` nor `https` |
| `https://other.test\@example.com` | refused | `\` becomes `/`, so the host is `other.test` |

The backslash rule mirrors browsers, which read `\` as `/` in a web URL.

**Unparseable input.** Assert a refusal. Optional chaining leaves the host empty and both protocol comparisons false. The Python version reaches the same verdict by returning `False` on a `ValueError` from `urlsplit`.

**Wiring.** Construct your driver class as `new MyBrowser(backend, { urlPolicy })`, where `backend` wraps your automation library. Confirm that `navigate` receives `docs.example.com` unchanged, since the driver gets the URL as Claude wrote it. Confirm too that `backend.goto` adds `https://` just as `isAllowed` does.